Five phases took one e-commerce platform from a single agent to evaluator agents. The first agent handled customer inquiries and proved value; a routing pattern then split order status, product questions and complaints. Each category next received a specialized agent, with context shared among them, followed by a multi-agent system coordinating inventory, payment and shipping. In the final phase, evaluator agents handled quality assurance and continuous improvement. The platform is not named in Anthropic's guide "Building Effective AI Agents," which describes the journey as an example of real-world evolution.